**`$ADMIN_TOKEN` for Claude Code self-hosted environments**

`$ADMIN_TOKEN` is a claude.ai OAuth access token belonging to an account that holds an Owner role. It authorizes the API calls that create and delete Claude Code self-hosted environments (public beta on Team and Enterprise plans). Mint it by running `claude auth login` with that account, then read the current access token from where Claude Code stored it, either the macOS keychain or `~/.claude/.credentials.json`. Read it fresh on each run and don't store a copy: the CLI rotates the access token, and the refresh grant is capped at 30 days.